Many harnesses rebuild each assistant turn from its text and tool calls before storing it. With an MCP connector server in play, store the turn untouched, because the leading blocks hold the tool list that the API fetched, and later requests can reuse it in place of another fetch from the server. Those are `mcp_tool_listing` blocks from the `mcp-client-2026-09-15` beta, which is offered on the Claude API and on Claude Models on Google Cloud (Anthropic managed). Whenever a request's `messages` contain one, send that beta header with it.